When someone clicks a past conversation in an app's sidebar, the app has to display it in the main view, and starting the agent is not required for that. The Claude Agent SDK keeps each conversation as a transcript on disk, so its messages can be loaded straight into the interface. In Python (`claude-agent-sdk` 0.1.51 or newer), the session management function for this job is `get_session_messages()`, which gives back the user and assistant turns in sequence.